**Asked by a solo developer:** My overnight refactoring agent can't be allowed to run up a big bill while I sleep. Telling the model to be frugal isn't enough. Can Claude Platform cut it off for me?

**Answer:** Yes, if the agent runs as a Claude Managed Agents session. Attach a session budget (beta) at creation: a hard cap in US dollars, written in cents, that the platform enforces on that one session.

```python Python
session = client.beta.sessions.create(
    agent=agent.id,
    environment_id=environment.id,
    budget={
        "type": "limit",
        "max_list_cost": {"amount": "800", "currency": "USD"},
    },
)
```

That caps the run at $8, though the request in flight still completes and can land a fraction over. The Messages API has no session budgets. Its task budgets count tokens and are advisory: the model uses them to self-regulate within one agentic loop.